`-var "user_profile_id=uprof_..."` belongs on every Terraform apply when a Claude Enterprise Frontier Safeguards (EFS) S3 bucket serves one customer of a company that offers Claude to its own customers, unless the copy of the file already has the value written in. The rule holds whether the customer or the company runs the apply. With the value, the IAM roles accept only the calls Anthropic makes for that customer. An empty value opens them to calls for the whole organization, which can include the company's other customers. A later apply missing the value stops before changing anything.